**`BetaToolResultBlockParam` and the beta imports of a Python loop**

`BetaToolResultBlockParam`, from `anthropic.types.beta` in the Claude Python SDK, is the beta tool result type, and it has `status` just as the standard type does. The beta types include the wait tool too. A loop built on async tools, which answers slow calls with `status: "running"` and finishes them later, therefore moves to `client.beta.messages.create` with a new `create` call and new type names only. The move is needed for a beta feature such as server-side `fallbacks`, along with that feature's beta header, and not for async tools.

```python
from anthropic.types.beta import BetaContentBlock, BetaMessageParam, BetaToolResultBlockParam, BetaToolUnionParam
```